**Q: My router checks for `name == "computer"` on calls from `computer_toolset_20260801` and never matches. What am I missing?**

You're reading the wrong field. With the computer use toolset, `name` holds the member tool, while the string `"computer"` appears in `toolset_name`:

```json
{
  "type": "tool_use",
  "id": "toolu_01WkoTUvSHDzTBu2xnGk8Ep8",
  "name": "left_click",
  "toolset_name": "computer",
  "input": { "coordinate": [512, 742] }
}
```

Match on `toolset_name` to recognize a desktop call, then use `name` to pick the action. Loop over the whole response too, since a single turn frequently contains several of these `tool_use` blocks, which is called a batch action. Your application executes all of them, in order, in an environment you control, and sends back one `tool_result` block per `tool_use` block.